**`user.role_changed` in the Claude for Government Compliance API**

`user.role_changed` is the audit event that the Claude for Government Compliance API returns when someone's role changes. It can name two different people: `actor` identifies the administrator who made the change, while the top-level `user_id` and `user_email` identify the user whose role changed. The `old` and `new` fields hold the roles before and after. This excerpt shows an Owner becoming a Primary Owner:

```json
{
  "type": "user.role_changed",
  "actor": {
    "type": "user_actor",
    "user_id": "usr_00000000-0000-0000-0000-000000000001",
    "email_address": "tenant-admin@agency.example.com"
  },
  "user_id": "usr_00000000-0000-0000-0000-000000000002",
  "user_email": "person@agency.example.com",
  "old": "owner",
  "new": "primary_owner"
}
```